Midway through a tabletop mystery game, the app changes what it asks the Claude API to return: clue cards during the investigation, then a verdict sheet with different fields for the accusation round. Players notice a long pause exactly at that switch.

The game uses structured outputs, which enforce a schema on the response, together with prompt caching, which reuses the already-processed start of the conversation. Changing the format mid-conversation costs time twice. A new or changed schema pays a one-time wait while it compiles, and the format change also invalidates the prompt cache. Uncached input tokens add to the time to first token, and by the accusation round the conversation is long.

Keeping the schema stable for the whole session avoids both costs. The developer can design one format that serves both phases, then confirm on the game's eval, its quality test set, that answers hold up.